Billing line items for a Claude Enterprise organization show the seat type name "Claude Enterprise" once Anthropic has migrated the organization off Standard and Premium seats. The new name refers to the single seat that replaces both older types, with usage billed at API sticker price. After the flip, admins should open Organization settings → Billing and confirm that the number of Claude Enterprise seats matches their expectations.